**We have 10,000 developers behind 4 egress IPs, and they'll sign in to the Claude apps gateway evenly over about an hour. What goes in the config?**

Dividing 10,000 developers by 4 addresses gives 2,500 per address. Spread evenly across an hour, about 420 of them sign in during each 10-minute window. Doubling that to allow for retries and for people using both Claude Code and Claude Desktop, then rounding up, gives 1,000. Set both per-IP sign-in limits to that value in `gateway.yaml`:

```yaml
rate_limits:
  device_authorization: { max: 1000, window_seconds: 600 }
  device_verify: { max: 1000, window_seconds: 600 }
```

`device_authorization` limits sign-in starts, and `device_verify` limits code submissions.